# How to set up Claude Tag in an IT help channel

Claude Tag is Claude working in a team channel, where people tag it as @Claude. These steps make it the first responder for an internal IT help channel.

**1. Connect the tools.** Connect the IT knowledge base and the ticket queue to the channel. Claude answers from the knowledge base and files tickets in the queue.

**2. Turn on proactive replies.** With proactive replies on, Claude replies in the thread of each new request even though nobody tagged it.

**3. Assign the job once.** Give Claude Tag the work as a standing responsibility, meaning an ongoing job and not a single task. One message in the channel does this. An example:

> @Claude, from now on, answer each new request in this channel from the IT knowledge base. Ask for any missing details, and pass what you can't resolve to the owner.

After that message, Claude answers each new request in its thread, asks for whatever the requester left out, and hands unresolved requests to the owner, the person who makes the decisions on them.

**4. Fill in what the history lacks.** Look at the channel's history before sending the message. If it does not show who the owner is or where the policies are kept, add both to the message.

**5. Check the answers for the first weeks.** The owner reads some of Claude's answers, opens the article linked in each one, and compares the answer with the policy. Where the two do not match, the owner corrects Claude in that thread.